**Q: If I use Claude Desktop with my Claude for Government account all the time, will it keep me logged in forever?**

No. Claude Desktop asks you to sign in again once 30 days have passed since you last signed in to it on that computer. That limit comes into play only if nothing else ends the session first. Two other limits can arrive sooner: the idle timeout, which expires a session after a period of inactivity, and the maximum session length, which your agency or organization can set and which applies even during continuous use. The 30 days count from your last Claude Desktop sign-in on that particular computer, not from your most recent activity.